`experimental-claude-tag-2026-10-21` is the beta header for the Claude Tag API. It covers the endpoints for Bundles, the named sets of access (such as connectors, repositories and credentials) that are attached to Slack channels or workspaces so that Claude can use a team's tools. The API has beta status, and only Claude Enterprise organizations can use it.